"Open Claude" on the Lock Screen is a shortcut to the Claude for iOS app, available on iOS 18 and above. Once it has been added to one of the two bottom circular slots and the customization has been confirmed with "Done," the user activates it with a tap and hold. That gesture opens Claude for iOS from the Lock Screen.